Port 9464 is for monitoring that scrapes session metrics at capacity 1, and port 8080 is the health port that probes and monitoring use, unless `--health-port` names a different one. SSH is optional, applies to VMs, and should come only from the network you connect from. With everything else blocked, these make up the inbound rules for a self-hosted runner in Claude Code's self-hosted Agent Proxy setup, which is in public beta.